`Security control attestation` is the constant written to `entity.type` when an Anthropic Compliance API `org_security_control_attestation_updated` activity is mapped to the Entity Management class (3004) of the Open Cybersecurity Schema Framework (OCSF) 1.6.0. It names the managed entity, which is the organization's attestation for a security control. Next to it, `entity.type_id` is always `99` (Other), and `entity.uid` is an unchanged copy of the activity's `control`.

```json
"entity": {
  "type_id": 99,
  "type": "Security control attestation",
  "uid": "mdm_chat_required_organization"
}
```